Okoro maintains a library-catalog tool for Claude, described as "Helps with books, including reservations." Reservations are not built yet, and the wording never says when the tool should be used. He wants it listed by Anthropic.

His tool is "Instructional Software" under the Anthropic Software Directory Policy: Software that gives Claude tools or capabilities through natural language descriptions, such as Model Context Protocol (MCP) servers and Skill folders. Each tool or capability must be defined in narrow, unambiguous language that says what it does and when to invoke it. The description must precisely match actual functionality, with no unexpected functionality and no undelivered features, and it must not confuse or conflict with other Software in Anthropic's Directories.

Okoro should cut the reservation claim and write something like: "Searches this library's catalog by title or author. Use when the user asks whether the library holds a book."